Before approving a change to how employees connect Claude to their work tools, a chief information officer at an insurance broker asks her team a familiar question: which other companies are doing this?

Anthropic gave three names when it announced enterprise-managed auth on June 18, 2026. HubSpot, Ramp, and Webflow were among the organizations rolling it out across their teams. The feature lets admins provision MCP connectors, which link Claude to work tools through the Model Context Protocol, for a whole organization through its identity provider. Anthropic wrote "among the organizations," so the three are examples of Claude customers deploying managed connections, and the claim is that they were rolling the feature out as of that date.